Adaptive thinking has no fixed position in a tool loop, the cycle in which Claude calls a tool, receives its result in a new request and continues. Because the feature starts over for every request on Claude Platform, Claude can think before the first tool call, think after any tool result, or finish the loop without thinking. Code that drives the loop has to cope with a thinking block at any of those points and with its absence.